A treasury manager has just received a spreadsheet of unnamed addresses while onboarding a new account, and filling in the owners will take him several days. He is unsure whether to stop the setup or press on.

The `tres-onboarding` skill in the TRES Finance plugin for Claude Code allows either. Step 6 exports unidentified addresses as an XLSX workbook that the user reviews and fills in offline, so the skill tells Claude to offer a pause at this point and resume later. If he pauses, he says "continue onboarding" when the names are ready.

He may prefer to continue immediately and label the contacts later. In that case the flow skips to Step 8, Rollup Rules, passing over Step 7, the step that imports the labeled contacts file.